A technical writer, Samir, hears that his organization keeps a plugin library on claude.ai, and he has uploaded plugins of his own there too. He wants to install from both in his terminal, yet nobody can give him a repository address.

Claude Code doesn't need one for these. In terminal sessions where plugins sync from your claude.ai account, claude.ai can also list plugin marketplaces, which are catalogs of plugins. Examples include an organization's plugin library and a person's own claude.ai uploads. Such a marketplace is added by its name instead of by a source like a git URL.

Adding one requires Claude Code v2.1.273 or later. Samir finds the names on the **Marketplaces** tab of `/plugin`, or in the `From claude.ai:` section that `claude plugin marketplace list` prints.